An upgrade job at a commercial print shop looks in the container registry, picks whatever images it finds for the claude.ai link to the order-queue MCP server, and trusts them if their signatures pass.

For a Claude Enterprise MCP tunnel, that logic has a gap. Older signed releases also pass the cosign signature check, so a pass says nothing about whether the release is current. The registry is therefore the wrong place to pick from.

The engineer takes the chart version and the three digests from the MCP tunnel releases page: one for the Helm chart, one for `tunnel-gateway` (the proxy) and one for `tunnel-client`. Each begins with `sha256:`. Those values replace the placeholders in the verification command and in the later setup commands.

The same page matters if Anthropic's signing identity changes, because it gives the new value for `--certificate-identity-regexp`.